**What decides an agent's access if my `wag` credential has no scope? And is scope an array?**

It's a string holding a space-separated list, not an array. In self-hosted Claude Managed Agents, a `wag` credential is the vault credential for a workload authorization grant (beta), and its `auth` object looks like this:

```json
{
  "type": "wag",
  "mcp_server_url": "https://mcp.example.com/tickets",
  "scope": "tickets:read"
}
```

`type` is `wag`, `mcp_server_url` names the MCP server, and `scope` lists the access you ask for. When `scope` is omitted, the authorization server's rules set what the agent can do. Keycloak is the exception to treating it as optional: if Keycloak is your authorization server, set `scope` every time.